**How to build a Streamlit chat interface for a Claude support bot (Python)**

Anthropic's example customer support bot is Eva, an assistant for Acme Insurance Company that runs on `claude-opus-5-6`. Its API logic sits in a `ChatBot` class that wraps the Anthropic SDK, and its interface is a Streamlit app. Put the following in `app.py`, where `TASK_SPECIFIC_INSTRUCTIONS` is the task prompt kept in `config.py`:

```python
import streamlit as st
from chatbot import ChatBot
from config import TASK_SPECIFIC_INSTRUCTIONS


def main():
    st.title("Chat with Eva, Acme Insurance Company's Assistant🤖")

    if "messages" not in st.session_state:
        st.session_state.messages = [
            {"role": "user", "content": TASK_SPECIFIC_INSTRUCTIONS},
            {"role": "assistant", "content": "Understood"},
        ]

    chatbot = ChatBot(st.session_state)

    for message in st.session_state.messages[2:]:
        if isinstance(message["content"], str):
            with st.chat_message(message["role"]):
                st.markdown(message["content"])

    if user_msg := st.chat_input("Type your message here..."):
        st.chat_message("user").markdown(user_msg)

        with st.chat_message("assistant"):
            with st.spinner("Eva is thinking..."):
                response_placeholder = st.empty()
                full_response = chatbot.process_user_input(user_msg)
                response_placeholder.markdown(full_response)


if __name__ == "__main__":
    main()
```

1. Seed the history. On first load, the app stores the task instructions as a user turn, followed by the assistant reply "Understood", and hands the session state to `ChatBot`.
2. Draw past turns. The slice `[2:]` leaves out the two seeded messages, and the string check hides tool use blocks.
3. Handle input. The customer's text is echoed at once. An empty placeholder is then created inside the assistant bubble under a spinner, and it is filled with the value that `process_user_input` returns.
4. Launch the app with `streamlit run app.py`.

Because Streamlit is a Python framework, this interface exists in Python only. The `ChatBot` class is the part that can be rewritten in any language.